# What Changes and What Stays in a Plugin Customization

The cowork-plugin-customizer skill in Anthropic's knowledge-work-plugins repository draws a line between what Claude edits when adapting a plugin to an organization and what it leaves alone.

| Edited | Example |
|---|---|
| Placeholders, in generic setup of a template | `~~Jira` → `Asana` |
| Content | Instructions, skills, workflows or references |
| URL patterns | `tickets.example.com/your-team/123` → `app.asana.com/0/PROJECT_ID/TASK_ID` |
| Configuration values | Workspace IDs, project names, team identifiers |

| Left alone | Rule |
|---|---|
| Names | The plugin and its files are not renamed |
| Package name | It follows the original directory, so `coder` yields `coder.plugin` |
| Unanswered items | The value stays unchanged when the user skips or doesn't know |

A placeholder is a `~~`-prefixed customization point in a template. It is replaced only when a real value is available. If the user cannot supply one during generic setup, the placeholder remains where it is.

Names are kept for the whole job. The skill limits customization to replacing placeholder values and updating content, and the finished `.plugin` file carries the directory's original name.

To find the values that do get edited, the skill points Claude to supporting files. `references/search-strategies.md` gives query patterns for knowledge MCPs, the company's chat, document and email connections, aimed at tool names and organization values. `references/mcp-servers.md` covers the MCP discovery workflow, the category-to-keywords mapping and config file locations. `examples/customized-mcp.json` shows what a fully configured `.mcp.json` looks like.